**I'm new to selling custom items on Etsy. How would the Create Listing for Etsy plugin let buyers give me a name to engrave?**

The skill you want is `add-personalization`, one of the skills in the Create Listing for Etsy plugin from the Claude marketplace. It sets up personalization fields on an Etsy listing, and a name to engrave is one of the kinds it covers. A field can also be a choice list or a photo upload. The skill sets the fields up with clear instructions, and you can attach an extra price, though that part is optional. It is intended for sellers of custom or personalized items, so an engraved product is the sort of case it serves.